**Telling two credentials apart in the access trail**

*One service uses a Compliance Access Key and another uses an Admin API key. How can I see which one hit the Claude Compliance API?*

It takes a server-side filter plus a client-side step. Scope the Activity Feed query to access events:

```bash
curl --fail-with-body -sS -G \
  "https://api.anthropic.com/v1/compliance/activities" \
  -H "x-api-key: $ANTHROPIC_COMPLIANCE_ACCESS_KEY" \
  -H "anthropic-version: 2026-10-21" \
  --data-urlencode "activity_types[]=compliance_api_accessed"
```

Then, in your client, keep the activities whose `actor.type` is `api_actor` and read `actor.api_key_id` from each. That value attributes the access to a specific Compliance Access Key or Admin API key. Expect possible gaps: some Compliance API calls, including successful ones, produce no such activity.